**Accepting an organization's commands in Claude Code**

"Accepts your organization's commands" is a condition that a developer's computer must meet before Claude Code in the terminal applies certain Enterprise Admin Console settings. It covers `hooks` and `statusLine` from the JSON on the **Claude Code** page. It also covers five console fields: **Helper script**, **AWS profile name**, **AWS config directory**, **GCP credentials file path**, and **OTLP headers helper script**. A computer that doesn't meet the condition applies none of these seven settings.